# Glossary: download vocabulary in Claude's browser use tool

These terms belong to the browser use tool (`browser_toolset_20260801`), a client toolset on the Messages API in which your application runs the browser and answers each call with a `tool_result`.

**`browser_state` block.** A structured content block in a tool result. It lists open tabs in `tabs` and side effects of the call in `state_changes`.

**Download entry.** One object in `state_changes` describing something that happened to a file download started by a click or navigation. It goes on the result of the call during which the event took place. The API writes one line of text per entry for Claude, so your own result text does not have to describe the download.

**`download_id`.** An identifier your application chooses, such as `"dl-1"`. A download runs asynchronously and may finish several calls after it began, and this value links its events. It cannot be empty.

**`download_started`.** Marks the beginning. It carries `download_id` and `url` and accepts nothing else.

**`download_completed`.** Marks a finished download. Besides `download_id` and `url`, it may include `path` and `size_bytes`, the latter a non-negative integer.

**`download_failed`.** Covers both failures and cancellations. Besides `download_id` and `url`, it may include `error`, holding the reason if the browser supplies one.

**Declared fields.** The fields a `type` lists are the only ones its entry may carry, so `error` has no place on a completion and `size_bytes` has none on a start. Optional values show up in the rendered line only when you send them.

**String limits.** `download_id`, `url`, `path` and `error` are each capped at 4,096 characters and may not contain control characters or Unicode line or paragraph separators.

```json
{
  "type": "download_failed",
  "download_id": "dl-1",
  "url": "https://example.com/pricing/price-list.csv",
  "error": "Canceled"
}
```